Metrics for a Node.js sports-recap service lump every Claude failure into one counter, and the team wants separate counts for timeouts, network trouble, and billing. The Claude TypeScript SDK supplies the classes as properties of `Anthropic`:

```typescript
if (err instanceof Anthropic.APIConnectionTimeoutError) {
  count("timeout");
} else if (err instanceof Anthropic.APIConnectionError) {
  count("connection");
} else if (err instanceof Anthropic.APIError) {
  count(err.status === 402 ? "billing" : "api");
}
```

`APIConnectionTimeoutError` is a client timeout, where the SDK stopped waiting. `APIConnectionError` is any connection failure before a response arrives, timeouts included, so it comes second. `APIError` is the broadest, adding error responses and error events in a stream, and its `status` identifies statuses with no class of their own, such as 402. A stream whose connection drops partway is the exception: `APIError` doesn't catch it.